Two sessions on Kenji's machine run the same extension, and both update a shared task file and a stored counter. He worries that one will overwrite what the other just saved.

Claude Code 2.1.333 added compare-and-set for mods, the plugin code that extends Claude Code. Compare-and-set means making a change conditional on the version that was read earlier.

For files, `$.fs.stat` returns a `version`, and `$.fs.write` and `$.fs.remove` accept `ifVersion`. Kenji's mod stats the task file, keeps the `version`, and passes it as `ifVersion` when it writes.

For stored keys, `$.store` lets a mod read a key with its version, then `set` or `delete` with `ifVersion`. The call acts only while the key stands at that version, which is the condition his counter needs.